# Exercise: improving a task description for Claude Managed Agents

Onboarding to Claude Managed Agents, the hosted product in which Anthropic runs the agent loop, begins with the developer describing the job. The quality of that description matters because it arrives before any configuration and the proposed agent config is drafted from it.

**First attempt:** "An agent for our Linear board."

This names a service but leaves out both required parts. A description states what the agent should do and what starts it, which is a person, an event or a schedule.

**Second attempt:** "Every Friday afternoon, read the issues closed in Linear that week and produce a spreadsheet grouped by team."

Now the work is clear and the trigger is a schedule. The draft can fill in an agent config, which is versioned, reusable, and made of four parts:

| Part | What the description suggests |
|---|---|
| Tools | The prebuilt toolset and a Linear MCP server |
| Skills | The prebuilt `xlsx` skill, since the output is a spreadsheet |
| Model | Proposed in the draft for the developer to react to |
| System prompt | Instructions for grouping closed issues by team |

Mentioning Linear has one more effect. The Linear MCP server implies a Linear API token, so the proposal flags it right away as something needed at kickoff. The developer does not hand it over yet, because credentials are collected once, at session setup.

**Placing the result.** The agent config is one of three objects. The second is the environment config, which defines the sandbox and can serve many agents. The third is the session, a single run, so each Friday's report is its own session of the same agent.